Marta has just cloned a logistics company's repository and started using Claude Code. She wants two kinds of setup: things the project needs, such as its build instructions and a few specialist helpers, and things she wants for herself in all six repositories on her laptop. She can't tell where either kind belongs.

Claude Code keeps its configuration, including instructions, settings, skills and subagents, in a directory named `.claude`, and there are two of them. The project has its own `.claude/` directory for project settings, rules, skills, subagents and other configuration. The global counterpart, `~/.claude/`, sits in her home directory, and configuration files there apply to her in every project on that machine.

Marta therefore puts the logistics-specific material in the repository's `.claude/` and her cross-project preferences in `~/.claude/`.